A bucket lookup lets a platform find customer buckets under Anthropic's Enterprise Frontier Safeguards (EFS). Setup files go with it, and the platform can review them. Who holds a bucket matters in EFS. When the platform holds a customer's bucket, the platform's team reviews the Safety Cases. A customer holding their own bucket reviews their own Safety Cases, and the platform can't respond to those.